**Am I right that each row of the readiness assessment in Anthropic's Enterprise AI Transformation Guide is rated 1 to 6, with the scores grouped in pairs?**

Yes. Each of the eight dimensions in the readiness matrix of Anthropic's Enterprise AI Transformation Guide is scored from 1 to 6, and the scores fall into three levels of two points each. A score of 1-2 is "Building foundation," 3-4 is "Growing capability," and 5-6 is "Transformation ready." For every dimension, such as executive commitment or data infrastructure, the matrix gives a short description of what each level looks like, so an organization can match its situation to a level and pick a score.